**Questions and answers for members using Claude Desktop v1.37937.0 (2026-08-25)**

*Can I attach an Excel file?*
Yes. This version began to attach .xlsx and .xls spreadsheets as text, where earlier versions refused them. It also added legacy Word .doc files, which open like .docx.

*Why can't I share a chat artifact any more?*
If your organization's admin turned Artifacts off, this release removed artifact sharing for its members.

*Did the links that I sent earlier break?*
No. Links that were already shared kept working.

*How do I dictate in the Claude in Chrome side panel?*
Allow the microphone once in the extension's settings. The release listed dictation among its Cowork additions.

*My company uses a third-party (3P) deployment. Why does chat suggest plugins?*
For 3P deployments, v1.37937.0 added suggestions in chat for plugins and skills, and they come from your organization's own library.

*Does the 3P Code tab have the Files panel?*
It gained the panel, including Show in Files, in this release. Other features that came over from the standard app at the same time were emoji autocomplete, inline prompt suggestions in the composer and interactive MCP app widgets in the conversation.

*Can Claude see what my terminal printed in a 3P deployment?*
The release added the ability to let Claude read output from the Code tab's integrated terminal panel.